`target.id` in the Python SDK holds the ID of a Bundle target, the object that an attach call returns in the Claude Tag API (beta, Claude Enterprise organizations only). A Bundle target is one attachment of a Bundle, a named set of access for Claude, to a Slack channel or workspace.

```python
client = anthropic.Anthropic()

target = client.beta.organization.claude_tag.bundles.targets.create(
    "capp_011CZkZjLP1cWxj5EtMmdgbq",
    target={
        "type": "slack_channel",
        "slack_channel_id": "slch_011CZkZmRt4vNq8sHbYw2KdX",
    },
)

print(target.id)
```

The printed value looks like `btgt_...`. Detaching the Bundle later requires that ID and the Bundle's `capp_` ID.